While tidying up a car-repair diagnosis chat, a developer pulls request settings into one shared dictionary. The server holds each conversation between turns, and the question is which settings belong on every call and which on the first only.

With message threads (beta) on Claude's Messages API, a create request opens the thread and continue requests send just the new messages. When you pass `thread` yourself in Python, a continue request repeats the create request's fixed fields: `model`, `max_tokens` and the top-level `cache_control`. The `system` prompt goes on the create request only, because a continue that includes it is a 400.

```python
FIXED = dict(model="claude-opus-5-6", max_tokens=16000,
             cache_control={"type": "ephemeral"},
             betas=["message-threads-2026-08-12"])

first = client.beta.messages.create(
    **FIXED, system="You help diagnose car faults.",
    messages=[{"role": "user", "content": "My brakes squeal."}],
    thread={"type": "create"})

second = client.beta.messages.create(
    **FIXED, messages=[{"role": "user", "content": "Only when cold."}],
    thread={"type": "continue", "previous_message_id": first.id})
```